**Design note: choosing keys for a table of Cowork responses**

The table stores one row per `assistant_response` event from Cowork's OpenTelemetry export, which is available on Team and Enterprise plans. Cowork logs this event when the model completes a response containing text output, and the event requires Claude desktop app version 1.17377 or later.

*Event columns.* The event supplies `event.timestamp`, `event.sequence`, `model`, `request_id`, `response_length` and `response`. `request_id` identifies the API request. The `tool_use_id` column is nullable, because the attribute is present when Claude delivered the text by calling a message tool.

*Context columns.* Events also include eight standard attributes: `session.id`, `organization.id`, `user.account_uuid`, `user.account_id`, `user.id`, `user.email`, `workspace.host_paths` and `terminal.type`. `session.id` uniquely identifies a session, while `organization.id` and `user.account_uuid` are the UUIDs of the organization and the user's account.

*User key.* Three candidates were compared for sessions that run in the cloud.

| Candidate | Behavior in a cloud session | Decision |
| - | - | - |
| `user.id` | It is random and not derived from the account or device. It can change each time the session stops running and resumes, leaving several values in one session. | Rejected |
| `user.email` | It can be absent, for example when a scheduled task runs in the cloud. | Rejected |
| `user.account_uuid` | It is the attribute to use for grouping cloud events by user. | Chosen |

The general description of `user.id`, an anonymous device/installation identifier, should not be read as a device link for cloud rows.

*Scope.* This design assumes a first-party deployment. `organization.id`, `user.account_uuid`, `user.account_id` and `user.email` appear only there, so a third-party deployment cannot use this key.